**Hello! Our paralegals currently tag every incoming agreement by hand with who signed, when, and which clauses appear. Is that something Claude can take over?**

Yes. That tagging is metadata extraction, and needing it automated is one of the indicators for using Claude on legal documents. Claude can efficiently extract and categorize details such as the parties involved, dates, contract terms and specific clauses. Once the information is organized this way, a large document set becomes easier to search, analyze and manage. The capability is especially useful for contract management, for compliance checks and for creating searchable databases of legal information. Decide in advance which details you want, and name them for Claude so that it knows what to pull from each agreement.